Three components come together in one Claude marketplace plugin for keeping a Mac's disk from filling while it runs Claude Code agents. There is a command, `/hygiene-status`; a skill, `mac-agent-hygiene`; and a piece called Mac Agent Hygiene that runs on the user's own computer. All three are included in the plugin MSApps Mac Agent Hygiene.